A shared PostgreSQL server at a ferry company already holds timetables and bookings. The developer of a crew-rostering agent must tell the administrator exactly what to add to it.

Self-hosted Claude Managed Agents on Kubernetes uses a login role and a database that share one name, `cma_server`, on PostgreSQL 16 or later. The password is generated with `openssl rand -hex 32` and saved as `PG_PASSWORD` in the temporary file `secrets.env`. The administrator connects, for example with `psql`, and runs this SQL with that password in place of `...`:

```sql
CREATE ROLE cma_server LOGIN PASSWORD '...';
GRANT cma_server TO CURRENT_USER;
CREATE DATABASE cma_server OWNER cma_server;
```

The same password is then stored as `PGPASSWORD` in the Secret `cma-server-db` in the `cma-server` namespace. Deleting `secrets.env` later in the install loses nothing, because that Secret keeps the password.